**Claude calls a tool name that the Claude Code session doesn't have**

If the name in a tool call matches nothing in the session's list of tools, the turn doesn't end. Claude receives an error as that call's result, reads it and keeps working, which is why a single occurrence calls for no action from the user. The text Claude Code uses for this case is `Error: No such tool available: <tool name>`. You also see it when Claude Code shortened a call's tool name to 200 characters.